An administrator-managed settings document, such as the one Claude for Government delivers, can supply the OpenTelemetry collector for Claude for M365 add-ins, and the add-in then follows that document. It includes only the content categories the administrator selected. It sends log records for prompts, model calls, and tool calls to `{your_url}/v1/logs`, and sends spans only while the administrator has traces turned on. Tool inputs arrive only when their category is selected. Tool outputs need both their category selected and traces on.